Anthropic Sandbox Runtime (srt) denies writes by default, but a few paths are writable without appearing in the configuration: the child process's stdio, `/tmp/claude`, and, as a convenience, `~/.npm/_logs` and `~/.claude/debug`. The last two, both under the home directory, are dropped when a `denyRead` entry covers them. They are kept when an `allowRead` entry beneath that deny re-opens them. Listing them in `allowWrite` keeps them writable under a home read-deny.